`anthropic-version` and `x-api-key` are the two headers in Anthropic's cURL requests to the usage endpoint of Claude Platform's legacy Usage and Cost API. The first carries `2026-10-21`, and the second carries the Admin API key held in `$ANTHROPIC_ADMIN_KEY`. The reporting window travels in the query string as timestamps. This call returns a week of daily usage for a Claude Console organization:

```bash
curl "https://api.anthropic.com/v1/organizations/usage_report/messages?\
starting_at=2025-01-08T00:00:00Z&\
ending_at=2025-01-15T00:00:00Z&\
bucket_width=1d" \
  -H "anthropic-version: 2026-10-21" \
  -H "x-api-key: $ANTHROPIC_ADMIN_KEY"
```